A controller at a crypto fund wants three kinds of accounting rule: a fallback for low-volume assets, ordinary rules for specific cases, and one that keeps spam transactions out of the journal. She is using the tres-erp-rule-suggestions skill from the TRES Finance plugin for Claude Code, which writes rules in a `rules.json` format and converts them to the `upsertRule` input when applying them through the tres-finance MCP server.

Two flags decide the result. A rule with `is_default: true` becomes `type: "DEFAULT"`, and a rule where `is_default` is false or absent becomes `type: "CUSTOM_RULE"`. Separately, `is_ignore: true` becomes `isIgnore: true`, marking an ignore rule whose matching transactions are excluded from the journal.

```json
{
  "name": "Spam",
  "conditions": {"tags": ["SPAM"]},
  "accounts": {},
  "is_ignore": true
}
```

Her spam rule above has no `is_default`, so it is sent as `type: "CUSTOM_RULE"` with `isIgnore: true`.